A 400 `thread_fingerprint_mismatch` on the Claude API can come from switching server-side fallback on or off partway through a message thread (beta, header `message-threads-2026-08-12`), the feature that lets Messages API requests send only new messages. Presence is what must stay constant: a thread created with the field needs it on each continue request, and a thread created without it can't gain it later. Changing the value between requests is allowed. The field in question is `fallbacks`.